A pet-adoption site converts shelter write-ups into records with a name, an age and a size of small, medium or large. Its old trick was ending the request with an `assistant` message containing the first characters of the JSON. On `claude-opus-5-6`, such a prefill draws a 400 error from the Messages API.

Structured outputs are the replacement when the goal is JSON matching a schema, since they make the response follow that schema. The developer ends `messages` with a `user` message and supplies the schema through `output_config.format`. For the size field, an `enum` listing the three options keeps the value within them.

One exception applies to the `enum`: on Claude 5.5 and earlier models, capitalization isn't covered by the restriction. If the site runs on one of those models, its code shouldn't count on the letter case matching exactly.